**AgentPhone tool reference**

The AgentPhone connector in the Claude marketplace exposes its features over MCP, the Model Context Protocol, through which tools are made available to a model. Its listing names 24 tools and five groups of capabilities: phone numbers, messaging, calls, agents, and contacts and usage. This sheet covers three of those groups along with the webhook tools.

**Phone numbers.** An agent can buy, list, attach and manage numbers from the US and Canada.

- `buy_number`
- `list_numbers`
- `attach_number`
- `detach_number`

**Messaging.** Messages travel in both directions, with support for threads, replies, media and group chats.

- `send_message`
- `get_messages`
- `get_conversation`
- `list_conversations`

**Contacts and usage.** This group keeps an address book and tracks three kinds of usage: messages, calls and numbers.

- `manage_contact`
- `list_contacts`
- `get_usage`
- `account_overview`

**Webhooks.** A webhook is a web address of your own that a service sends events to. Webhooks are not one of the five named capability groups, but three listed tools concern them.

- `get_webhook`
- `delete_webhook`
- `list_webhook_deliveries`

The four groups of tools above account for 15 of the 24. The other nine belong to the two remaining capability groups, calls and agents.